**Q: Minor release of the `anthropic` Python SDK broke a rare edge case in my code. Not types, not internals. Allowed?**

It can be. The Anthropic Python SDK generally follows Semantic Versioning (SemVer), where breaking changes normally mean a new major version, but it names three kinds of backward-incompatible change that may go out as minor versions. Two concern static types and undocumented library internals. The third may be the one you hit: changes that aren't expected to impact the vast majority of users in practice. The test is expected real-world impact, so a change can be technically breaking and still arrive in a minor release. An unusual usage pattern may put you in the small group that notices it.